**My code crashed reading `output.task.subject` after Claude looked up a task. What comes back when the ID doesn't exist?**

You get `task: null`. In the TypeScript Agent SDK, the `TaskGet` tool returns `TaskGetOutput`, whose `task` is either the full record or `null` for an ID that isn't found. The full record has `id`, `subject`, `description`, `status` (`"pending"`, `"in_progress"` or `"completed"`), and the string arrays `blocks` and `blockedBy`. Guard before reading:

```typescript
// output is a TaskGetOutput
if (output.task === null) {
  console.log("No such task");
} else {
  console.log(output.task.subject);
}
```

In Claude Code v2.1.268 and later (SDK v0.3.268 onward), `TaskGet` needs an opt-in except on Claude Opus 4.7, Claude Sonnet 4.6, Claude Haiku 4.5 and earlier models.